A video editor set up an ad-generation tool through npm months ago and keeps forgetting to refresh the instructions his coding agent relies on. He wants updates to arrive with less fuss, without breaking what already works. The QuickDesign Claude Code plugin solves this. It distributes the skill (`SKILL.md` plus `references/`, `pipelines/` and `models/`) under `~/.claude/plugins/quickdesign/`, and new skill versions reach him when he runs `/plugin marketplace update`. He no longer needs the manual `quickdesign init --skill-only --force`.

His earlier npm setup of `@quickdesign/cli` put a copy of the skill in `~/.claude/skills/quickdesign/`. That copy can stay, since the plugin lives alongside it without conflict. For a clean switch, he deletes the old folder after the plugin is installed:

```bash
rm -rf ~/.claude/skills/quickdesign
```